"Did last month's rewrite of the agent's instructions actually help?" a product manager asks. The engineer responsible has only scattered build logs and can't compare them.

Anthropic's data team avoids this by storing its analytics eval results like telemetry, not like test logs. Every run of its question/answer tests lands in a warehouse table with the skill version, git SHA, model ID, per-assertion pass/fail, token count and wall-clock time. The skill here is the set of markdown instructions that Claude reads to do analytics. With those columns in place, "Did that change help?" becomes a query. The table also builds a time series, which catches slow regressions that a single CI run won't. The engineer could answer the product manager by comparing pass rates across two skill versions.